Claude Platform on AWS is not the same offering as Claude in Amazon Bedrock, and Anthropic documents the two separately. Its SDK client is `AnthropicAWS`. Configuring that client involves five topics: SigV4 authentication, credential precedence (the order that decides which credential is used), short-term API keys, a `workspace_id`, and region requirements. All five, along with the client for each language, are described at `https://platform.claude.com/docs/en/build-with-claude/claude-platform-on-aws.md`.